`anthropic_rbac_groups` is a data source in the Anthropic Terraform provider, which manages an Anthropic organization and Claude Managed Agents resources as code. It returns RBAC (role-based access control) Groups through `items`, a read-only attribute list. The provider is in public beta, and Anthropic notes that breaking changes may require configuration updates. `terraform init` installs it from the Terraform Registry for any configuration that uses its official source address:

```hcl
source = "anthropics/anthropic"
```